**When `--force` is required for a deployment**

`--force` on the Anthropic CLI's `ant apply` is needed, from version 2.18.0 onward, to apply a Claude Managed Agents deployment that was paused or unpaused since its last apply. A pause made by the server after a failed run counts the same as one made by a person. Before every use of the flag, the user should check that nobody made other changes to their resources. A coding agent adds it only once the user says to go ahead.

```sh
ant apply --force deployments/nightly.md
```